Per-attempt retry counts make the retrying done by a Claude app's eval runner visible. When the runner backs off and tries again, for instance after a 429 or overloaded error, it saves the retry count together with the attempt. A reader of the results can then compare attempts run with attempts scored. That difference belongs in the eval's data, and the bill should not be the only place where it appears.